`ant beta:memory-stores` is the command group in the `ant` CLI for working with Claude Managed Agents memory stores. A memory store is a workspace-scoped collection of small text documents that persists across sessions, and the feature is in public beta. The CLI sits alongside the SDK methods, such as `client.beta.memory_stores.*` in Python, and the raw HTTP routes under `/v1/memory_stores`. Commands follow this pattern:

```
ant beta:memory-stores ...
```